# Porting guide: moving a `wag` credential request from cURL to Java, PHP, C# or Go

Teams often prove out a workload authorization grant (WAG) with cURL and then rewrite the call in an SDK. WAG is a beta feature of Claude Managed Agents, available by request, that gives an agent access to an OAuth-protected MCP server under its own identity. The starting point adds a `wag` credential to an existing vault:

```bash
curl --fail-with-body -sS \
  https://api.anthropic.com/v1/vaults/vlt_011CZkZDLs7fYzm1hXNPeRjv/credentials \
  -H "Authorization: Bearer $(ant auth print-credentials --access-token)" \
  -H "anthropic-version: 2026-10-21" \
  -H "anthropic-beta: managed-agents-2026-04-01" \
  -H "content-type: application/json" \
  -d '{
    "display_name": "Tickets",
    "auth": {
      "type": "wag",
      "mcp_server_url": "https://mcp.example.com/mcp",
      "scope": "tickets:read"
    }
  }'
```

The bearer token here comes from CLI sign-in, though any supported credential can fill that header.

Work through the fields of `auth` one at a time, keeping the type set to `wag`.

1. **Server URL (required).** `mcp_server_url` is the server's `https` URL as declared on the agent. Capitalization differs in all four languages: Java writes `mcpServerUrl`, PHP `mcpServerURL`, C# `McpServerUrl`, and Go `MCPServerURL`.
2. **Scopes (optional).** `scope` turns into `Scope` in C# and Go.
3. **Account identifier (optional).** `aud_tenant` is missing from the request above. Add it when the server requires the identifier of your account on its authorization server, such as `acme-prod`, which typically happens when you hold several accounts on one server. Java and PHP call it `audTenant`; C# and Go call it `AudTenant`.

Check the values before the ported code runs. All three fields are immutable once the credential exists, so a mistyped URL, scope or account identifier is corrected by replacing the credential.